**Besides the tools for objects, records, sequences and tasks, what else is in the Unify plugin for Claude? Anything for agents?**

Yes, two of the tools in Unify's Claude marketplace listing have agents in their names: `list_agent_runs` and `cancel_agent`. The first is named for listing agent runs and the second for cancelling an agent. The listing also shows two more tools that fall outside the object, record, sequence and task groups, `answer_question` and `get_me`. All four belong to the Unify plugin, which connects to Claude for finding, enriching and sequencing sales prospects from 40+ data sources.